One test run was all a developer at a podcast hosting company used to judge a redesign of her coding agent. She had freed the main agent, Claude Fable 5.1, to keep working while helper agents (subagents) run. In that test it launched a helper, waited for it, and finished no sooner. She suspects a bug.

That run is consistent with a correct setup. Even when the start tool returns immediately and results arrive in a later `user` message, Claude Fable 5.1 still often waits. What drops on coding tasks is the average time to completion, and the savings come from the runs in which the lead agent carries on with other work. A single run in which it waits says little, so she should compare average completion time across many coding tasks before and after the change.